**Where do I check what my Claude API keys have been doing?**

Two pages in the Claude Console cover this. The Logs page is at platform.claude.com/logs, and the Usage page is at platform.claude.com/usage. Anthropic recommends reviewing both regularly for your API keys, as part of monitoring usage and logs closely.

Routine checks matter because of what a leak costs. Anyone who obtains and uses your Claude API key incurs charges on your behalf, so watching logs and usage is one of the practices that help protect your Claude Console account from unauthorized access and charges.